# Design note: an LLM gateway that carries Claude Code's auto mode checks

**Problem.** Claude Code's auto mode checks actions before they run, and server-side checks do most of that work wherever they are on. A gateway or proxy placed between Claude Code and the API is the most common reason those checks fail to reach a session. Users then see a notice ending in "this session isn't eligible", which names the gateway whenever Claude Code can identify it.

**Principle.** Where the upstream accepts the format that the gateway receives, Claude Code expects the gateway to relay requests and responses without changing them.

**Request path.** Two items let the checks through, and they travel as a pair, so both must be forwarded unchanged:

- the `anthropic-beta` header
- the `safeguards` body field

The Amazon Bedrock InvokeModel format differs in one respect: the gateway forwards the `anthropic_beta` body field in place of the header.

**Response path.** Responses and streaming events go back to Claude Code with no fields dropped and no tool-use IDs rewritten. The `safeguard_results` field has to be kept, since it lets the results of the checks through.

**Client follow-up.** After the gateway meets these requirements, anyone who set `CLAUDE_CODE_AUTO_MODE_SERVER=0` removes it. New sessions then use the server's checks again. `CLAUDE_CODE_AUTO_MODE_SERVER` is a temporary setting and may be removed in a later Claude Code release.